Anthropic's location inference for platform security and anti-abuse is mandatory in Claude's consumer products, including Claude Free, Pro and Max. It works at the country/region level and cannot be toggled off. Anthropic's stated reason is that this use is necessary to protect its users and its business. More detail is available in Anthropic's Privacy Policy.